**A colleague told me that a big Canadian institutional investor is using Claude's financial product and has talked publicly about it. I think she meant BCI. Have I got that right?**

That's correct. British Columbia Investment Management Corporation (BCI), which Anthropic describes as one of Canada's leading institutional investors, uses Claude's Financial Analysis Solution. BCI discussed this in an on-demand webinar with Anthropic called "Transforming Financial Analysis at scale: How BCI leverages Claude's Financial Analysis solution." Under the heading of real business impact, the session covered examples of BCI's implementation and use of AI in its investment processes. Ben Letalik, BCI's Senior Director, Digital Transformation & Innovation, was the featured speaker from the investor's side.